A supplier-negotiation tool has a sales deck promising manufacturers Anthropic's safeguards program, and the engineering manager wonders what must be settled before anyone opens a settings page. Offering Enterprise Frontier Safeguards (EFS) to customers on Claude Platform has two prerequisites.

The first is approval: Anthropic has to have approved the company to offer EFS. That approval has a limit, because not every approved company can offer EFS for what Anthropic calls a promptable offering. Being approved doesn't answer that question alone.

The second is a chosen path, which settles who holds the key and the bucket. It has to come early because step 3 (connecting the bucket) and step 4 (creating the workspace that has EFS on) depend on it. With both settled, an Organization Admin can start in the organization that carries the manufacturers' traffic.